# Pull request: close the exception gaps in our Claude C# client

**Problem.** The worker wraps each Claude API call in `catch (AnthropicException)`. That C# SDK class misses two failures, because they arrive as .NET types. When the SDK stops waiting (a client timeout), the call throws `TaskCanceledException` from `System.Threading.Tasks`. When a connection breaks partway through a stream, it throws `IOException` from `System.IO`.

**Change.** `RunJobAsync` and the handlers are our own methods. The SDK classes come from `Anthropic.Exceptions`, and narrower ones go first because a class also catches its subclasses.

```csharp
try { await RunJobAsync(job); }
catch (Anthropic4xxException ex) { Reject(job, ex.StatusCode); }
catch (Anthropic5xxException) { Requeue(job); }
catch (AnthropicSseException) { RestartStream(job); }
catch (AnthropicIOException) { Requeue(job); }
catch (AnthropicException) { Escalate(job); }
catch (TaskCanceledException) { Requeue(job); }
catch (IOException) { RestartStream(job); }
```

**Notes for reviewers.**

- `Anthropic4xxException` covers every 4xx. A 402 has no dedicated class, so we identify it from `StatusCode` in that block.
- `Anthropic5xxException` takes every 5xx, 500, 504, and 529 among them.
- `AnthropicSseException` means the stream delivered an error event. `AnthropicIOException` means the connection failed before any response came back.
- Two broader classes were considered. `AnthropicApiException` matches all error responses, and `AnthropicServiceException` matches those plus stream error events. We skipped both because the 4xx, 5xx, and stream cases need different handling.

**Retries.** `MaxRetries` on the client is unchanged. The default is up to two retries, so a failing request can be attempted three times before these blocks run. Setting it to `0` would disable SDK retries and leave them to our queue.